**Briefing: Kai's reported results with Claude**

*Who.* Kai is a cybersecurity startup in North America. Its product is an AI-native platform for autonomous defense, in which Claude serves as the analysis layer. The platform autonomously investigates, triages, and remediates security findings across application security, enterprise and infrastructure.

*Whose figures.* Every number below is reported in the Kai case study on claude.com.

*Enterprise scanner findings.* Kai investigated and triaged 250 million vulnerabilities surfaced by enterprise scanners in 20 hours. It eliminated 83% of them as benign and triggered auto-remediation for the findings that were exploitable.

*Software Composition Analysis.* For one Global 1000 company, Kai processed 2.5 million Software Composition Analysis (SCA) findings drawn from 5,000 container images. The work took under an hour. Kai eliminated 99.5% as false positives, and the true findings were auto-remediated. The triage that Kai absorbed saved roughly 3 million engineering and security hours annually.

*Zero-day and supply-chain response.* Response time for these attacks fell from days or weeks to a few minutes. Within that response, all affected assets were identified, mitigation steps were generated, and threat hunting was launched, each autonomously. When threat intelligence identified a new supply chain attack, Kai delivered a remediation solution within minutes.

*Reading note.* The two elimination rates describe different workloads. The 83% figure belongs to the 250 million scanner vulnerabilities, and the 99.5% figure belongs to the 2.5 million SCA findings.